`$params` was the single array that held all arguments of a call in the Anthropic PHP SDK for the Claude API in v0.4.0 and earlier releases. Streaming code that passes arguments by name, as shown below, needs v0.5.0 or later. On an older release the same call throws `Unknown named parameter $model`.

```php
$stream = $client->messages->createStream(
    model: 'claude-opus-5-6',
    maxTokens: 64000,
    messages: [['role' => 'user', 'content' => 'Write a haiku']],
);
```